**Reference: what Claude Code's `telemetry` mod calls on `$`**

Claude Code's built-in `telemetry` mod records plugin analytics. Like any mod, it reaches the engine through `$`, the interface passed to its hooks. Each call below is made on the interface that the `engine.create` fold handed the mod.

| Group | Calls | Notes |
| --- | --- | --- |
| Session | `session.authorize`, `session.identity`, `session.id`, `session.model`, `session.surfaces`, `session.cwd`, `session.repo`, `session.version` | From `session.identity` the mod reads `kind` alone. |
| Machine | `session.machine` | Gives the system, kernel and hardware, and which package managers and runtimes are on the PATH. |
| Configuration | `settings.read`, `env.get` | `env.get` reads the switches and the describing variables, by literal name. |
| Files | `fs.read`, `fs.list`, `fs.exists` | |
| Time | `clock.after`, `clock.sleep` | |
| Network | `http.fetch` | |
| Logging | `ui.log` | Output goes to the debug log. |

Calling a session method differs from hooking a session event, and the mod does both. The `session.*` entries in the table are calls that it makes. Separately, it attaches hooks to two session events: `session.start`, which tells it whether a person is at the prompt, and `session.end`, at which it sends the analytics rows that are still waiting.